Loading plugin directories for a Claude Code session is the job of the `--plugin-dir` flag, and from v2.1.280 an environment variable can do the same for one or several directories. Windows joins the paths with `;`, while Unix joins them with `:`. A relative entry such as `./my-plugin` gets skipped, so use absolute paths or ones beginning with `~`. The variable is named `CLAUDE_CODE_PLUGIN_DIRS`.

```powershell
$env:CLAUDE_CODE_PLUGIN_DIRS = "C:\plugins\lint;C:\plugins\deploy"
claude
```